**Do I have to hand-write the polling loop for a self-hosted Claude Managed Agents sandbox, or does the SDK have something?**

The SDK has it: `EnvironmentWorker` is the primary way to run a self-hosted worker. It wraps the whole cycle of polling Anthropic's work queue, dispatching the work and executing tools in your container. Its `.run()` method is the always-on loop, which keeps going until you cancel it.

In Python, given an `AsyncAnthropic` client authenticated with your environment key:

```python
from anthropic.lib.environments import EnvironmentWorker

worker = EnvironmentWorker(
    client,
    environment_id=environment_id,
    environment_key=environment_key,
    workdir="/workspace",
)
await worker.run()
```

If you prefer the command line, `ant beta:worker poll` is the other way to run a worker.